Week six and week twelve after a launch, once the first boost is gone, cannot be reliably forecast from the forces that produced the launch energy. Friends of the founder, prospective buyers at an investor's other portfolio companies and a spike from a Hacker News headline are all short-lived. Mistaking such early traction for proof that the market needs the product is the challenge that Anthropic's Founder's Playbook, written for founders of AI-native startups, calls "falling for false product-market fit."